The `read:project_tags` scope lets an Enterprise Admin API key list an organization's project tag keys as they're stored. The stored spelling matters for the Usage and Cost Analytics API's project tag reports (beta header `analytics-usage-cost-2026-08-24`). A report request ignores case in keys, yet rows show each key in its stored form, which may not match what the request sent. Code that reads a value from a row must therefore use the stored key. Tag values, unlike keys, are case-sensitive in the request.